A consultant is setting up defect reporting at a plant whose old quality files cannot be searched. A technician suggests marking every new problem as the first of its kind, since nothing earlier turns up.

The nonconformance report (NCR) contract in the claude-for-manufacturing plugin rules that out. Its required `recurrence` field has a value for this situation, `no_searchable_history`, which is deliberately kept distinct from `first_occurrence`. The contract cites the plugin's file `absent-is-not-zero.md` for the reasoning: silence reads as "no recurrence," which is a much stronger claim than the evidence supports.

An empty result from files that cannot be searched says nothing about whether the defect is new. The consultant's answer to the technician is that these reports carry `recurrence: no_searchable_history`, which tells the `root-cause-capa` skill and human readers that the history was not available to judge.